# How to resume JWKS polling for a federation issuer

A federation issuer is an external OIDC identity provider registered with your organization in the Claude API, and its JWKS configuration says where its signing keys come from. The system can pause JWKS polling automatically. These steps turn it back on with the beta Update Federation Issuer endpoint.

**1. Get the right credential.** The endpoint needs an OAuth access token with the `org:admin` scope. Run the command below, or obtain the token through a workload identity federation rule. An Admin API key is not accepted.

```bash
ant auth login --scope org:admin
```

**2. Send only the polling field.** The endpoint performs a partial update and every body parameter is optional, so `name`, `issuer_url`, `jwks`, `check_jti` and `max_jwt_lifetime_seconds` can be left out. Here `$ORG_ADMIN_TOKEN` holds the OAuth token and `$FEDERATION_ISSUER_ID` holds the issuer's ID.

```bash
curl https://api.anthropic.com/v1/organizations/federation_issuers/$FEDERATION_ISSUER_ID \
    -H 'Content-Type: application/json' \
    -H 'anthropic-version: 2026-10-21' \
    -H "Authorization: Bearer $ORG_ADMIN_TOKEN" \
    -d '{"jwks_polling_disabled": false}'
```

`false` is the single value that `jwks_polling_disabled` accepts. Pausing is something the system does, and a request that sends `true` is rejected.

**3. Read the response.** A 200 response returns the `BetaFederationIssuer` object. It has no `jwks_polling_disabled` boolean; the related field is the timestamp `jwks_polling_disabled_at`. The `poll_status` object beside it reports `consecutive_failures`, `last_fetched_at` and `next_poll_at`. The same object also carries `id` (for example `fdis_01SDCCSbTxrXDpWc1phhtcfK`), `name`, `issuer_url`, `jwks`, `check_jti`, `max_jwt_lifetime_seconds` and `archived_at`.